**The `env` field of a `claude plugin eval` case**

`env` sets extra environment variables for the child session, the process in which the agent under test runs during a Claude Code plugin eval. It defaults to `{}`. Every key must match the pattern `EVAL_[A-Z0-9_]*`, and any other key fails the run. The `claude plugin eval` command is available in Claude Code v2.1.269 or later.

```yaml
---
env:
  EVAL_BUILD_MODE: release
---
```